Existing MCP (Model Context Protocol) clients and servers that use Roots, Sampling or Logging keep exchanging the same messages during the deprecation period, because no wire-level protocol change is made in that time. What does change is labeling: the schema marks the three features with `@deprecated` annotations, and their documentation pages carry deprecation notices. This three-part plan comes from SEP-2577, the Final proposal created 2026-04-14. It records the design as accepted and does not reflect protocol changes made after finalization.